**Q: One Agent Skill per request, right? I've been chaining Claude API calls: spreadsheet analysis first, slides second.**

A single Messages API request can specify as many as 20 Agent Skills, and the ones you list compose together for complex workflows. Your two steps can share one call. In Python, the `container` value would be:

```python
container = {
    "skills": [
        {"type": "anthropic", "skill_id": "xlsx", "version": "latest"},
        {"type": "anthropic", "skill_id": "pptx", "version": "latest"},
    ]
}
```

Send it with the code execution tool, which Skills require: `tools=[{"type": "code_execution_20250825", "name": "code_execution"}]`. Excel analysis plus a PowerPoint presentation is a good pairing, as is custom domain logic plus document generation. The ceiling of 20 isn't a target, because including unused Skills impacts performance.